**A Bedrock client that used to warn now fails at startup**

Under `anthropic` 0.x, a Python client for Claude on Bedrock that had no region printed a warning and fell back to `us-east-1`. On 1.x the same line stops with `ValueError` as soon as the client is built. Check env files, Dockerfiles, deployment manifests and AWS profile config for a region. If none turns up, find out which region the deployment should use instead of inventing one, and pick `"us-east-1"` only after confirming that the fallback was what ran before. Then set `AWS_REGION` or pass `aws_region=` to `AnthropicBedrock()` or `AsyncAnthropicBedrock()`.

```python
client = AsyncAnthropicBedrock(aws_region=region)
```